**How an MCP server URL gets routed through a tunnel**

Whether an MCP (Model Context Protocol) server URL goes through a given tunnel in the Claude API depends on its host. When that host is a subdomain of the tunnel's hostname, the URL is routed through the tunnel. Anthropic assigns the hostname, and it appears in the `domain` field of the `BetaTunnel` object returned by `POST /v1/tunnels`. This is part of the research-preview Tunnels API (header `anthropic-beta: mcp-tunnels-2026-06-22`), which can change with no deprecation period.